**Q: A colleague suggested adding an advisor model or enabling fast mode to cut our Claude costs. Will either one help?**

Neither saves money. With the advisor strategy, the working model consults a second model. On a coding benchmark in Anthropic's tests, that cost about 2.1 times as much as the model alone and added about 1.4 calls per attempt. The gain on coding was small enough that it may be chance, and on chart reading the advisor produced a loss.

Fast mode on Claude Platform buys speed. You pay twice the standard token prices for up to 2.5x higher output tokens per second, and quality is unaffected. Pick it when output speed is worth the premium. For a lower bill, start with prompt caching.